**What can I configure on the web fetch tool?**

*What fields does Claude's web fetch tool take in the Messages API? Which are optional?*

The definition has a `type` naming the version, such as `web_fetch_20250910`, and `"name": "web_fetch"`. The optional parameters are `max_uses` (a limit on fetches), `allowed_domains`, `blocked_domains`, `url_sources`, `citations` and `max_content_tokens` (maximum content length in tokens). Setting `citations` to `{"enabled": true}` turns on citations for fetched content.

```json
{
  "type": "web_fetch_20250910",
  "name": "web_fetch",
  "max_uses": 10,
  "allowed_domains": ["example.com", "docs.example.com"],
  "url_sources": {
    "client_tool_results": { "type": "none" }
  },
  "citations": { "enabled": true },
  "max_content_tokens": 100000
}
```

The example omits `blocked_domains` because it can't be combined with `allowed_domains`. Later versions add `use_cache` (from `web_fetch_20260309`) and `response_inclusion` (from `web_fetch_20260318`).